Deciding whether subpoenaed documents are privileged is left to counsel in Anthropic's claude-for-legal litigation-legal plugin; the triage memo gives only a first-pass scoping. To show that checking remains, the memo attaches the verification tag `[SME VERIFY]` to its attorney-client and work-product assessment, and again to its line on other privileges, which names trade secret, HIPAA, state and common interest. This division of responsibility is written into the privilege analysis of the subpoena-triage skill's `triage.md` template.